Working in WSL2 on a Windows PC, Dana wants scripts launched by Claude Code to leave her source folder untouched. She added `./src/*` to the project's write-blocking list, but a formatter still rewrote files there.

Claude Code's `sandbox.filesystem` write lists (`allowWrite`, `denyWrite`, and `ask` entries for writes) support just one wildcard on Linux and WSL2: a trailing `/**`, which makes `~/build/**` cover the same directory as `~/build`. So `./src/*` is read literally. It matches a file or directory inside `src` whose name is `*`, and when no such thing exists it matches nothing. Dana should drop the asterisk in `.claude/settings.json`, since `./src` covers everything under `src`:

```json
{
  "sandbox": {
    "filesystem": {
      "denyWrite": ["./src"]
    }
  }
}
```

To cover only some files, she can add one entry per path.